**What can I see from my Claude calls if I already use OpenTelemetry?**

*Our backend is already traced with OpenTelemetry. Can Claude API calls show up in those traces, and what about the tools my agent calls?*

Both can appear. With OpenTelemetry, the Anthropic SDK can emit one span, a record of a single traced operation, for each request that it sends. It can also emit a span for each tool use that the SDK's tool runner runs. You view these spans in your observability platform, where they're nested inside your application's own traces. The SDK uses the tracer provider that your application registers, which is the OpenTelemetry object that creates spans and hands them to your exporter. Register it before the first call that you want traced, and your SDK calls stay the same.